Lucia, a director of engineering, wants to show that her teams ship faster since adopting an AI coding tool. She fears it is too late, because nobody measured anything before the change.

Anthropic's guidance for Claude Code on Google Cloud says the comparison point is already there. Impact metrics assess how Claude is delivering measurable engineering outcomes. They compare throughput, cycle time and review speed against a baseline, and they add qualitative measurements on specific bodies of work. Anthropic notes that the needed baseline already exists in an organization's delivery history in source control and tickets. Lucia pulls her earlier pull request and ticket records as the "before" figures, sets current results against them, and describes particular pieces of work alongside the numbers.